**My understanding is that Claude notices which parts of my prompt stay the same between calls and serves those from cache. Right?**

No, Claude prompt caching has no detector for stable content. The lookback, which is the backward walk from a `cache_control` breakpoint, asks one question at each position: did an earlier request write an entry for this prefix? Writes occur only at breakpoints. A contract template that has been identical for a thousand calls still yields no hit when the lookback passes over it, if no earlier request ever set a breakpoint on one of those blocks. To make the unchanged part readable from cache, put `cache_control` on its last block, so that a request writes an entry there and later requests have something to match.